The verifier key set is the collection of keys that the Compliance API serves for checking checkpoint signatures on the Access Transparency transparency log (beta). Fetching it is the first step of a verification run, and its contents need filtering. For each key, base64-decode `public_key` and take the SHA-256 of the result; that digest, computed by you, is the key's fingerprint. Retain a key only if you support its algorithm and its fingerprint is listed in Anthropic's Published key fingerprints table. Record the dates that the table gives for each key as well.